# Timing reference for Claude Code self-hosted runners

In a Claude Code self-hosted environment (public beta on Team and Enterprise plans), a runner is the process on your host that polls Anthropic for cloud sessions and holds a lease on each one it claims. Two groups of timers govern it.

## Polling

| Situation | Timing |
| :- | :- |
| Time allowed per poll request | 10 seconds |
| First retry after a failed request | A second or two |
| Each further failure | Gap doubles, up to 20 seconds |
| Lease close to expiring | Gap is shortened |

A failure here means a timeout, a lost request, or a response the runner can't parse, such as an intercepting proxy's own page. Live sessions continue to be served throughout.

## Retirement

`--retire-at <epoch-seconds>` names the moment a runner stops accepting new work. It then releases each active session by the same path as `--release-idle-session-min`, so the user's next message resumes the session on a fresh runner. Once every session is released, the runner exits 0.

| Session state at retire time | What the runner waits for | Limit |
| :- | :- | :- |
| Mid-turn | The turn to finish, then the session's process to report the turn's end to Anthropic | `SELF_HOSTED_RUNNER_POST_TURN_SETTLE_MS` on the report |
| Turn finished, background tasks running | The tasks | 60 seconds, then release even if they're still running |
| Tasks finished, follow-up turn that reads their results not yet run | That turn to start and finish | `SELF_HOSTED_RUNNER_BG_RESULT_GRACE_MS` on the start |

Versions before v2.1.280 released a mid-turn session as soon as its turn finished, without waiting for the report.